**Q: Who is asking for Caylent's Anthropic consulting work, and what do those buyers want?**

Demand for ACE, Caylent's Anthropic Consulting and Engineering practice, was concentrating among software-intensive enterprises, according to Anthropic's case study on Caylent. The company's team saw the question from those enterprises changing, and said: "They have stopped asking whether AI belongs in the software development lifecycle and started asking how to operationalize it." In Caylent's reading, then, these customers had moved from deciding on AI to working out how to put it into operation. ACE, launched in April 2026, embeds forward-deployed teams inside customer organizations to build integrations and internal capabilities.